**We auto-install individual plugins from a marketplace on our bootstrap server. Do I need to push new config for each release, and can people just uninstall them?**

No config push is needed. With per-plugin auto-install from a trusted origin, meaning a `url` marketplace on your inference gateway's or bootstrap server's origin, Claude Desktop on 3P fetches a newly published version without a configuration change and without relaunching the app.

Whether users can uninstall depends on the mark in `marketplace.json`. If a user removes an `"auto_install"` plugin, it doesn't come back. A `"required"` plugin can be neither removed nor turned off, and Claude Desktop reinstalls it for anyone who had removed it under an earlier version.